Ingrid administers developer tooling for two hundred engineers. Asking every team to add a line to its own settings has produced patchy results, and she would rather assign each person's cost group centrally.

A Claude apps gateway allows that. The Claude Code key `attributionProject`, which names the group a developer's spend is logged under, can be served in a gateway policy, so the group is set from the gateway.

Before creating a new policy for this purpose, she should review what her developers receive today. A policy created for this can replace a developer's current policy or their endpoint-managed settings.

The usual conditions for logging spend by group still hold: `billing_group_tag` is set in the `admin:` block of `gateway.yaml`, the group is spelled as the identity provider sends it, and gateway replicas and developers' machines run Claude Code v2.1.327 or later.